When the question is about one job, build, deploy, stuck pipeline or slow request, that is, one subject that has an id and a timeline, the answer comes as a verdict with three kinds of figure. An overview comes first, zooms follow, and a "where the time went" breakdown closes the set. The claude-tag-oncall plugin's `references/charts.md` calls this shape the time chart.